**Where to keep a project on a Mac that Claude Desktop reaches over SSH**

A project stored under `~/Downloads`, `~/Documents` or `~/Desktop` on a remote Mac may be off limits to Claude Desktop, because macOS can block SSH logins from those locations. Relocating it elsewhere in your home directory is one fix. The other needs that Mac's administrator, who can enable **Allow full disk access for remote users** in **System Settings > General > Sharing > Remote Login**, at the cost of opening the whole disk to all remote users. The block shows up as `Couldn’t access this folder`, or as `Couldn’t open this path` while browsing for a folder.